Small edits need only small requests in Claude Managed Agents. A developer who fixes a typo in an agent's system prompt can send `system` alone, and the agent's name, description, model, tools, MCP servers and skills stay as stored. One place demands more care: a `model` object, once included, has to repeat the settings that should survive, such as the `inference_geo` geography pin, since omitted fields there are not preserved (apart from `effort`, when the model `id` stays the same). This keep-what-is-omitted behavior belongs to the agent update endpoint, `POST /v1/agents/{id}`.